Gareth lives in Emacs and runs Claude Code inside the `eat` terminal there. The text blinks while Claude writes, but scrolling behaves well, and he likes using the terminal's own scrollback. A colleague suggested fullscreen rendering, which would move scrolling inside Claude Code, and Gareth would sooner keep things as they are.

A narrower fix exists for his case. When flicker is the only problem, and the terminal supports synchronized output but Claude Code doesn't detect that automatically, setting `CLAUDE_CODE_FORCE_SYNC_OUTPUT=1` stops the flicker while leaving the renderer unchanged. Emacs `eat` is one such terminal.

```bash
CLAUDE_CODE_FORCE_SYNC_OUTPUT=1 claude
```

Both conditions matter. If Gareth's scroll position also jumped while Claude was working, flicker would not be the only problem, and switching to fullscreen rendering with `/tui fullscreen` would be the fix to use.